Create methods such as `client.Beta.Agents.New()` get automatic retries from the Anthropic Go SDK in just two situations: the API answered 429 Too Many Requests, or the SDK couldn't connect and therefore never sent the request. The API hasn't processed anything in either situation, so trying again can't produce a second resource. All other errors come straight back to the caller, even if the response includes `x-should-retry: true`. This narrower rule applies to some create methods, not to most SDK methods.